**Q: How does Claude actually "see" what I have open in Blender? Is it looking at screenshots or something?**

With the Blender connector, Claude reaches your open Blender scene through Blender's Python API, the scripting interface that exposes the scene to code. That access lets Claude read the scene and work with it directly, so you can ask about the objects, materials, modifiers or node setups in the file you have open and also ask for changes to them. A connector is a link between Claude and another application. This one is added in Claude Desktop and paired with an add-on inside Blender, and Blender has to be running on the same machine as Claude.